Flailing partway through a run and then giving up is how a Claude Managed Agents session behaves when it discovers a gap late: an absent tool, credential, data mount or context. A well-written request does not prevent it. Take a task that reads a data file and posts results through an MCP server. Is the file mounted, and is any named host reachable? Does the server have a vault credential? Does each action have a configured tool or MCP server? Answering these before creating the session is called reconciling resources.